# How to Build a Missing Plausibility Band File for a Legal Clinic

The `deadlines` skill in the legal-clinic plugin of Anthropic's claude-for-legal repository checks students' due dates against plausibility bands, which are typical ranges for each deadline type. Bands are keyed to jurisdiction. The skill takes the clinic's two-letter state code from this configuration file, which also holds the practice areas, warning days and supervising attorneys:

```
~/.claude/plugins/config/claude-for-legal/legal-clinic/CLAUDE.md
```

It then loads `references/plausibility-bands/{state}.md`, and the federal bands always load alongside. The plugin ships two starting points: `CA.md`, which is fully populated, and `IL.md`, which is a placeholder structure.

When no file exists for the clinic's state, the skill makes a hard stop at cold-start. It tells the supervisor that it can still add, report, update, complete and close deadlines but cannot sanity-check them against typical ranges. It must not substitute the California table for a clinic outside California.

A supervisor closes the gap in four steps:

1. Copy `references/plausibility-bands/IL.md` as a template.
2. Working from the state's rules, fill in one row for each deadline type the clinic sees most. Each row gives the typical range, the triggering-event handling, the computation-of-time rule and a short cite.
3. Save the result as `references/plausibility-bands/{state}.md`.
4. Re-run `/legal-clinic:deadlines`.

A supervisor may instead acknowledge the gap and proceed. In that case every entry the skill writes to the ledger, `~/.claude/plugins/config/claude-for-legal/legal-clinic/deadlines.yaml`, carries this marker:

```
warnings: no-plausibility-band
```

The supervisor's review should treat those dates as unchecked.